Every Monday, the operations lead at a regional bakery chain watched the same thing happen. The agent his contractor had built to help reconcile supplier orders worked out the quirks of each supplier's spreadsheet, finished the job, and then had to work them all out again the following week. He asked whether it could simply remember.

For agents built on Claude Managed Agents, memory addresses this. Announced in public beta on April 23, 2026, for API accounts, it lets an agent keep what it learns in one session and use it in the next. Anthropic's changelog describes the purpose as letting agents "carry what they learn from one session into the next instead of starting from zero each time." What the agent learned about the spreadsheets one Monday could be kept and used the Monday after.